A device group can't receive a Microsoft Intune app-protection policy; only user groups can. An admin protecting Claude for Intune, Anthropic's managed iOS app for Enterprise organizations, therefore needs a user group that holds every employee who will use it. Membership alone isn't enough, because an excluded group can still leave someone out, so exclusions deserve a check as well. An employee with no applicable policy gets signed out of the app. Both the included user group and the exclusion check belong to the policy's Assignments step.